A financial-report analysis tool needs a lower Claude bill. Its developer knows stronger models often use fewer tokens, so she considers adding the most capable tier available to her cost comparison.

In a cost-reduction search, the model × effort grid has tiers as rows and effort notches as columns. The frontier tier above the default top row, where one exists, sits outside that grid as an extension. It has repeatedly priced above the top row's medium-effort cell, and in one measured migration it cost about 7× the eventual winner. It therefore serves as a quality probe and not as a cost candidate.

The placement is decided per workload by a cost-plausibility screen, which projects each candidate tier's low-effort cost. The screen is one-sided: when in doubt, a tier stays in the grid. She should apply it to her report workload.